Dolores coordinates staff training at a publishing house. She has been emailing a survey to ask who actually works with Claude, and half the editors never reply. She asks the company's Go developer whether the answer can be pulled by a program instead.

It can. The Anthropic Go SDK's organization analytics include a listing of user activity, `client.Organization.Analytics.Users.List`. The developer passes a context and an `anthropic.OrganizationAnalyticsUserListParams` struct, and the SDK sends GET `/v1/organizations/analytics/users`. The result is a `*pagination.PageCursor[anthropic.AnalyticsUserActivity]`, which is a page of `AnalyticsUserActivity` items, plus an `error` to check first.

```go
// query is an anthropic.OrganizationAnalyticsUserListParams
page, err := client.Organization.Analytics.Users.List(ctx, query)
if err != nil {
	return err
}
```